**Holding location and identity steady across Seedance 2.0 segments**

Location continuity between clips of a talking-avatar video is handled by one phrase, "in the same exact setting throughout". Identity comes from `@Image1`, a label pointing at the reference image, so the person is not described word for word. Music, subtitles and on-screen text are suppressed with short lines, and Claude should not add a list of ambient sounds it wants. These pieces make up the segment prompt skeleton of the quickdesign plugin's UGC video pipeline:

```
@Image1 in the same exact setting throughout.
<one-sentence action/state for this segment>.
He/She/The person says: "<verbatim quoted speech>".
No music score. No subtitles or on-screen text.
Vertical 9:16 format.
```